A developer who works with AWS and wants a Claude platform that Anthropic itself operates, with same-day parity, has an option other than Amazon Bedrock. The two differ in what they support: server-side web search, for instance, is unavailable on Bedrock yet generally available on the Anthropic-run offering, and the message threads beta shows a similar split. That Anthropic-operated platform is called Claude Platform on AWS, and its feature support has to be looked up separately from Bedrock's.